PDF support lets a developer ask Claude about a document's pictures, charts, and tables in addition to its text. Sample uses include analyzing financial reports, extracting key information from legal documents, helping with translation, and turning document information into structured formats. Since the feature relies on Claude's vision capabilities, it is subject to the same limitations and considerations as other vision tasks.